With forty property descriptions still unwritten, a real-estate listing agent hit its spending ceiling and froze. The developer's workaround has been to start over in a fresh job and feed it the leftover addresses.

Restarting isn't needed. A Claude Managed Agents (beta) session created with a budget pauses when it reaches its cap, and either of two budget updates resumes the paused work automatically.

The first replaces the cap with a new `max_list_cost`, an amount in cents ("500" is $5). It must be strictly greater than the list cost the session has already consumed. The second removes the cap by passing `"budget": null`, written this way in Python:

```python
client.beta.sessions.update(session.id, budget=None)
```

Removal is one-way, because a removed budget can't be added back. For forty more descriptions, a higher cap keeps a ceiling in place.